**Troubleshooting risk detection in self-hosted Claude Managed Agents**

Risk detection reviews the recent sessions of selected agents on a self-hosted Claude Managed Agents server. These entries cover setup and shutdown problems.

**You don't have access to self-hosted Claude Managed Agents.** Access is by request, through your Anthropic account team. If you already belong to a Claude Console organization that has access, sign in to the Claude Console and switch to that organization.

**You can't get risk detection turned on.** Go through the prerequisites. The installed release must include risk detection, and upgrading the server moves you to one that does. Your sign-in needs the `admin` role. At the inference provider, the server's inference credential must be able to call `claude-haiku-5-5` (Claude Haiku 5.5).

**No alerts arrive by email.** Email alerts depend on email being set up on the server first.

**Your `serve: false` setting has no effect on Docker Compose.** Look in `.env` for a `CMA_RISK_DETECTION__SERVE` line. That line overrides the `serve` value under `risk_detection` in the settings file. Delete it, then follow the Docker Compose restart step.

**An agent you resumed is paused again.** With **Auto-pause**, the setting that pauses agents automatically, this can happen. An administrator's click on **Resume** on the agent's page lets it run, and the following check is able to pause it once more.